**What the MCP Inspector's `Host` check protects against**

The `Host` header check is the MCP Inspector's defense against a DNS-rebinding page. The web client injects its per-launch session token into `index.html` on every page load, so anything able to load the page could read the token from it. The origin allow-list cannot cover this case, because a same-origin `GET /` carries no `Origin` header and that list never sees the request. The `Host` check runs before every route and answers `403` to hosts that are not allowed.